**The game narrator that crashes after the battle**

A text adventure uses Claude as its narrator, with thinking turned off. Battles run at `high` effort, and to save money the developer drops `output_config.effort` to `low` partway through the conversation, when the party rests at an inn. That request fails with a 400 error from the Claude API:

```text
messages.N: output_config.effort 'low' differs from the 'high' in effect before it; effort cannot change when thinking is disabled on this model. Use effort 'high', or enable thinking.
```

His model is one of the Claude models that limit effort while thinking is off through `"disabled"` or `"between_tools"`. On them, effort cannot change mid-conversation in that state. The `messages.N` prefix gives the position of the message that set the new level. He can hold one level, `high` or below, for the whole story, or send `thinking: {"type": "adaptive"}` and vary effort by scene.